**Q: I added a Claude Tag channel rule just to attach a bundle by name, and now Claude shows up in new public channels on its own. Did I switch on something extra?**

No. Whichever way you add a channel rule, its pattern also becomes an auto-join pattern, and that makes Claude start joining matching public Slack channels when they're created or renamed. The two jobs are separate: the rule grants the bundle in matching channels Claude is in, while only an auto-join pattern or an invite adds Claude to a channel. The rule itself adds Claude nowhere.

After you add or change a rule, test it by starting a new thread in a matching channel.